The files for a supplier renewal are spread across an operations coordinator's downloads, an email thread and a shared drive. He wants Claude Cowork to compare the contracts, and he wants the results to land somewhere his manager can find them.

The answer is a single working folder. He collects four things in it: the current agreement, the renewal proposal, the usage export and the comparable quotes. A folder named `Procurement / Northwind-renewal-2026` might hold:

```
Northwind-MSA-2024-signed.pdf
Northwind-renewal-proposal-2026.pdf
usage-and-comparables.xlsx
```

He sets that folder as the working folder in Cowork's chat bar. Claude Cowork diffs the two contracts there, then writes its outputs back into the same folder, next to the inputs: the redline table of changed clauses and the negotiation brief. Source documents and results stay side by side.